**Reading key labels in the Claude Desktop on 3P configuration**

Claude Desktop on third-party (3P) deployments takes its configuration from several places: an MDM profile pushed by device management, a local configuration file, a bootstrap server that returns settings over HTTPS, or the Enterprise Admin Console. Each key's reference entry carries labels, and some of them say which of these places count.

The ordinary case has no placement label. When a key is marked neither MDM only nor Admin Console only, the MDM profile, the local file and a bootstrap response can all supply it.

An MDM only label removes the bootstrap server from that list. The name is slightly broader than it sounds, because the local configuration file still works. The exception is a key whose description says "MDM profile only", which the local file cannot set.

Admin Console only narrows the choice to a single channel. The app disregards such a key in a profile, in the local file and in a bootstrap response alike.

Two labels describe a key's stage of life. Beta means that the feature it configures is in beta. Deprecated means that third-party deployments have stopped reading the key, so any value is ignored and the key should be removed.

The required label applies to fields inside objects and lists. For example, `serverName` is required in each `orgPluginSettings` entry. The object or entry that holds such a field is not valid without it, and the consequence varies by key: Claude Desktop may drop just that entry, treat the whole key as unset, or apply a restrictive value in its place.